**Can't find the checkbox to dedicate a workspace to one customer**

*First EFS customer, fresh setup. I expected a checkbox called **Use this workspace exclusively for one of your customers** in the Claude Console, and it isn't there. We haven't added any user profiles so far. I thought those came last.*

The user profile comes first. That checkbox needs at least one user profile to exist, so create your customer's user profile and then look again. If the checkbox is still missing afterwards, ask your Anthropic account team.

You may find that the **Add user profile** control is missing from the Claude Console too. In that case, create the user profile with the API. Both fixes apply to platforms that offer Enterprise Frontier Safeguards (EFS) to their customers.